Expensive statements, memory usage, blocking sessions and deadlocks in an SAP HANA database fall under performance monitoring in one Claude Code plugin. Health checks, diagnostics and INI configuration fall under a different heading in that plugin, system administration. A user who needs either kind of tool inside a Claude Code conversation finds it in SAP HANA CLI, listed in the Claude marketplace.